**Email to a new cloud engineer: where to look for Anthropic access records**

Hi Tomás,

You mentioned searching AWS CloudTrail for signs of Access Transparency and finding nothing. That result is expected. Access Transparency is the feature that emits an `anthropic_access` event when someone at Anthropic views covered content, and for Claude Platform on AWS those events are generated in Anthropic's Compliance API. CloudTrail does not receive them. To read the Activity Feed on that platform, your IAM policy must allow `ListComplianceActivities`.

Amazon Bedrock is a separate matter, even though it is also on AWS. Bedrock is a partner-operated platform, so Access Transparency does not cover it, and the place to look is Bedrock's own transparency controls.

Google Cloud splits along the same line, and the product names differ only in the parenthesis. Claude Models on Google Cloud (Anthropic managed) is covered: its events land in the Compliance API, and you read them with Google Cloud credentials. Claude Models on Google Cloud (Google managed) is partner-operated and not covered, which again sends you to that platform's controls.

Microsoft Foundry is the shortest entry. Access Transparency is not available there.

One more check before you draw conclusions from an empty feed on either covered platform: the feature is offered to eligible customers and has to be on for the organization or workspace in question. Our Anthropic account representative can confirm whether it is.

When you label a deployment in the inventory, please record the full product name, since "AWS" or "Google Cloud" alone does not tell us whether events exist.

Best,
Hana